**A null `rbac_group_id` in a grouped usage report**

A null `rbac_group_id` has a specific meaning when a request to the Claude API's `GET /v1/organizations/analytics/usage` endpoint includes `group_by[]=rbac_group_id`. It marks the single unassigned row, which holds usage from users who belonged to no RBAC group (team) on that day. The day is a UTC day. The endpoint, Get Token Usage By Dimension, is in beta, requires an API key with the `read:analytics` scope or an Admin API key, and returns a 400 error to organizations with HIPAA readiness enabled.